A quarter (25%) of beta testers negotiated higher pay, and 93% acted on the advice they received. Half (50%) felt readier to resolve conflicts with an employer, while 61% reported a greater sense of influence over what they earn. These figures come from a group of 35 domestic workers who speak English or Spanish, and they appear in Anthropic's case study of Ask Aya, the Claude-based tool from the National Domestic Workers Alliance.